**Design note: when tool changes leave the Anthropic Ruby SDK tool runner**

In the beta tool runner (`client.beta.messages.tool_runner`), `#add_tools` and `#remove_tools` change the tools mid-conversation under the `inline-tools-2026-09-15` beta. The moment a change is sent depends on where the run stands.

*While a message is being handled.* The changes are gathered into one message with `role: :system`, kept in the order they were made, and placed right after that turn's tool results.

*Before any request.* Such changes come after the initial messages.

*After a paused turn.* A turn that ended in `pause_turn` is first sent back as it came. The changes wait for the request after that one.

*At the end of the run.* Whatever is still waiting is never sent.

Compaction adds further cases. With the `compact-2026-09-04` beta, `#compact_before_next_turn` schedules a request whose summary replaces the earlier messages. A tool change made on the same turn as that call goes out with the compaction request, and the runner keeps those tools added or removed afterward. The end-of-run rule still wins, however: if the compaction follows the last turn, waiting changes are never sent.

One rare gap needs handling by the application. A compaction response can come back without `tool_changes` although the messages it summarized added or removed tools. The model then returns to the tools listed in `tools:`, and the runner does not notice. To restore the change, call `#add_tools` or `#remove_tools` again after that compaction.

Each tool should also have a single mechanism. Applications may append `tool_addition` and `tool_removal` blocks themselves, but a given tool is managed either by those blocks or by the two methods, not by both.